`chatway-shopify-pre-purchase` is a skill in Shopify Customer Support by Chatway, a plugin listed in the Claude marketplace. It does three things: it finds unresolved Shopify pre-purchase questions in Chatway, groups them by what is blocking the customer, and drafts follow-ups. The questions it looks for concern Shop Pay, discount codes and product variants such as unavailable sizes.